**Decision guide: preparing a file for Claude API citations**

Citations let Claude point to the passages of a supplied document that back its answer. Documents reach the Messages API in `document` content blocks, and the right preparation depends on what kind of file you hold.

*Is it a Word document or an Excel workbook?* The `document` block does not support file types such as .docx and .xlsx. Convert the file to plain text and include the resulting content directly in the message content.

*Is it a .csv or .md file?* Files like these are plain text already. You can upload them with the content type set explicitly to `text/plain`.

*Is it a PDF with extractable text?* Send it as a PDF document. Three routes are open: base64-encoded data, a URL, or the `file_id` of a file uploaded through the Files API. Pick the one that matches where the file lives now.

*Is it a PDF made by scanning paper?* Check whether any text can be extracted from it. Claude can't cite images, so a scan without extractable text gives it nothing to cite.

*Is it a list, a transcript, or specially formatted text?* Choose a custom content document, in which you supply the text as your own blocks. Plain text and PDF documents are cut into sentences by the API, while custom content receives no additional chunking. It is also the type to pick when you want more granular citations. Its citations refer to block indices that start at 0.